**Two ways a replay experiment gives false answers**

A preserved-thinking replay against the Claude API can mislead in either direction. It can conceal a real fault: conversations reconstructed from the app's ORM or domain objects do not show how the history was re-serialized on the wire. It can also show drops that carry no information: `thinking` blocks captured under a different organization are dropped with no diagnosis. The remedies are to capture at the HTTP layer and to replay with an API key belonging to the organization that generated the capture.